# How to turn off Claude Tag direct messages, test the change and undo it

This procedure stops Claude Tag, which is Claude in your Slack workspace, from answering DMs on your organization's bill when they come from members who haven't connected a Claude account. It uses the **Allow direct messages** toggle and needs the Owner role.

## Before you start

The toggle is one of three controls that do this job. The others are turning on the restriction toggle and turning off the workspace's enable or respond switch. Each reaches members who are already using these DMs, and each changes something else. With this one, members who have connected their own Claude account also lose the ability to DM Claude.

## Turn it off

1. Go to `claude.ai/admin-settings/claude-tag`.
2. Select **Edit** on the **Direct messages** row. **Edit** is unavailable while **Enable Claude Tag in Slack** is off.
3. Turn off **Allow direct messages**. The change saves immediately.

## Test it

Ask a member with no connected Claude account to send Claude a DM. The expected reply is:

> Your Claude admin has disabled sending direct messages to Claude.

Had you used either of the other two controls, the reply would be a prompt to connect a Claude account. Nothing bills to your organization in either case.

## Undo it

Turn the toggle on again in the same dialog. A member who hasn't reached a limit (7 days, $50 or the **Default spend limit** when lower, or 50 sessions) can DM Claude again, and their daily briefs, the scheduled morning and end-of-day messages, resume. Turning the control off doesn't pause the time limit. A member's 7 days continue to run while it is off.